A Claude Enterprise organization that uses group configurations has more than one place to fill in when it restricts plugin marketplaces. Each group configuration needs the lists of allowed or blocked Git repositories, and the catch-all needs them too. The lists in question are `strictKnownMarketplaces`, which is the allowlist, and `blockedMarketplaces`, which is the blocklist.